Code review on a bike-share rebalancing agent turns up a disagreement. One engineer refreshes the tokens-left number before each call. The other sends the number once, right after the Python loop summarizes old messages, and drops it afterward.

Both miss half of how task budgets work. This beta Claude API feature (header `task-budgets-2026-03-13`, supported on models such as `claude-opus-5-5`) gives Claude an advisory token countdown, and `remaining` continues it after client-side compaction. The value is recomputed only when the history is replaced, never per request. The field itself goes on every request, not only the compacting one.

```python
# Runs only when the history is replaced
tokens_spent_so_far += removed_tokens  # usage of the messages just removed

# Sent unchanged on every request until the next replacement
output_config = {
    "task_budget": {
        "type": "tokens",
        "total": 128000,
        "remaining": 128000 - tokens_spent_so_far,
    },
}
```

Messages still being sent are excluded from that figure because the server counts them.